Marek migrates old reporting code with Claude Code on his laptop. To be safe, he raised the waiting time to half an hour, but some attempts still end after five or six silent minutes.

Two clocks govern a non-streaming request attempt in Claude Code, and the attempt ends at whichever runs out first. The request timeout equals `API_TIMEOUT_MS` when that variable has a positive value; otherwise it is 300 seconds in a local session. The body idle timeout, where it runs, ends the attempt by default after 5 to 6 minutes without a response, however high `API_TIMEOUT_MS` is.

```bash
export API_TIMEOUT_MS=1800000
```

Marek's setting above moves only the first clock, to 30 minutes. On a connection where the body idle timeout runs, a non-streaming attempt that gets no response still ends at the earlier limit.